**The grade-selection rule for whole-case re-runs**

A grade-selection rule determines which attempt's grade is kept when a Claude API eval runner re-runs entire failed cases. Any runner with that behavior needs the rule decided. The default is strict, so a case that passed only on retry is recorded as a fail. Usage is treated differently from grades: the usage of every attempt is counted, whichever grade lands.